**Conditional token fields: `id_token`, `refresh_token`, `refresh_token_expires_in`**

Three fields in the token response for signing in with Claude, currently a Beta Service, appear only under certain conditions:

- `id_token` comes back when `scope` includes `openid`. No other field in the response identifies the person.
- `refresh_token` comes back when the sign-in included the `offline_access` scope.
- `refresh_token_expires_in` counts the seconds left before the refresh token expires, and it is omitted whenever no refresh token is present.

Parsing code should allow for each of these to be missing.